# What a Fresh Runner Lacks, and How an `ant apply` Job Supplies It

A developer's laptop has the `ant` CLI, credentials and a person who can approve a plan. A GitHub Actions job on `ubuntu-latest` has to replace all three before `ant apply` (CLI 1.30.0 or later) can sync Claude API resources from the repository's files.

```yaml
- name: Install the ant CLI
  run: |
    VERSION=2.24.0
    curl -fsSL "https://github.com/anthropics/anthropic-cli/releases/download/v${VERSION}/ant_${VERSION}_linux_amd64.tar.gz" \
      | sudo tar -xz -C /usr/local/bin ant
- name: Fetch GitHub OIDC token
  run: |
    curl -fsS -H "Authorization: Bearer $ACTIONS_ID_TOKEN_REQUEST_TOKEN" \
      "$ACTIONS_ID_TOKEN_REQUEST_URL&audience=https://api.anthropic.com" \
      | jq -r .value > "$ANTHROPIC_IDENTITY_TOKEN_FILE"
- name: Apply
  run: ant apply --yes .
```

**The binary.** The first step downloads a pinned Linux release from GitHub and unpacks `ant` into `/usr/local/bin`.

**The credentials.** Workload Identity Federation is preferred to a stored API key. The second step asks GitHub for an OIDC token, which requires the `id-token: write` permission, and saves it at the path in `ANTHROPIC_IDENTITY_TOKEN_FILE`, for example `/tmp/gha-jwt`. The job's environment also defines `ANTHROPIC_FEDERATION_RULE_ID`, `ANTHROPIC_ORGANIZATION_ID` and `ANTHROPIC_SERVICE_ACCOUNT_ID`. The resulting identity must reach the organization and workspace recorded in the lockfile, `claude-lock.json`.

**The approval.** With no terminal attached, `ant apply` shows its plan and halts with `cannot ask for confirmation without a terminal; re-run with --yes to apply, or --dry-run to see the plan only`. The `--yes` flag stands in for the person. The trailing `.` names the project directory. Omit it, and the run reconciles only files already in the lockfile, skipping any file that was just added.